Comparing file timestamps is how a developer at a public-radio station has been guessing whether a certificate swap worked. The station's playlist tools use two Claude Enterprise MCP tunnels on Docker Compose: one whose certificate authority (CA) the setup component created, and one with a CA and key that the station supplied.

`openssl verify` answers the question directly, by checking that the CA signed the stored server certificate, `tls.crt`. For the setup-created CA, from the deployment directory:

```bash
sudo openssl verify -no-CApath -no-CAstore -CAfile data/ca.crt data/tls.crt
```

For the station's own CA, from the directory that holds the new `ca.crt`, with `/path/to/mcp-tunnel` replaced by the deployment directory:

```bash
sudo cat /path/to/mcp-tunnel/data/tls.crt | openssl verify -no-CApath -no-CAstore -CAfile ca.crt
```

The developer continues only if the check prints `OK`. Any other output means that nothing gets revoked.